Tenants of a co-working space submit lease PDFs and floor-plan pictures through a portal, which passes their links to an agent. On the production server, which uses a cloud provider for inference, the agent answers as if it had seen a web address and nothing else.

That is what it received. On a self-hosted Claude Managed Agents server, a `url` source in a user message loads only if the server calls the Claude API with no model gateway. Otherwise the model gets the URL alone.

Have the portal send the content itself. Use a `base64` source for images and documents, or a `text` source for a document.

Workers are held to a stricter rule: the server returns a `400` error for any worker tool result that has a `url` source.